**Q: Someone told me Claude for Manufacturing isn't supposed to hand over a quote as a text or Markdown file. True?**

That is correct. The plugin's shared reply rules state "Never `.txt` or `.md` for a document", where a document is something a person reads, signs or sends, such as a quote or an 8D. Two reasons are given. A plain-text quote reads as a draft nobody finished, and plain text is what a person gets when no format is named. The rules therefore name formats explicitly: a customer quote's saved copy is a Word `.docx` file, and a table someone works in, such as the internal cost sheet, is an Excel `.xlsx` file.